**HTTPS traffic and passwords with an Anthropic Java SDK proxy**

*I figured `Proxy.Type.HTTP` was the wrong choice because my Claude API calls use HTTPS. Also, our proxy asks for a password. What should I use?*

Keep `Proxy.Type.HTTP`. Despite its name, it also carries HTTPS requests, so this Anthropic Java SDK configuration covers your traffic:

```java
import com.anthropic.client.AnthropicClient;
import com.anthropic.client.okhttp.AnthropicOkHttpClient;
import java.net.InetSocketAddress;
import java.net.Proxy;

AnthropicClient client = AnthropicOkHttpClient.builder()
    .fromEnv()
    .proxy(new Proxy(Proxy.Type.HTTP, new InetSocketAddress("proxy.example.com", 8080)))
    .build();
```

The password is a separate step. The `Proxy` object above supplies the hostname and port. For a proxy that needs a password, also call `proxyAuthenticator()` on the same client builder, in addition to `proxy()`.